**Q: Our security team requires every process on our workstations to start through a company launcher that sets up the sandbox and network rules. Can Claude Code work with that?**

Yes. Claude Code supports organizations that require a mandatory launcher, one that applies a sandbox, network controls, or credential injection before a binary runs. Set the environment variable `CLAUDE_CODE_PROCESS_WRAPPER` to your launcher's absolute path, such as `/opt/corp/launcher`. Claude Code then runs the launcher, passing the Claude Code command as its arguments, for the processes it starts from its own binary: the background service, every session that service hosts in agent view, and its relaunches after an update.

The variable needs Claude Code v2.1.208 or later and is ignored on Windows. Sessions that users start themselves in a terminal aren't covered by it and need separate handling.